An integrations developer scripts Claude Code with `-p` in a freshly cloned folder. His MCP server connects, but without the headers that his shell command is supposed to generate. The output includes:

```text
MCP server 'internal-api': headersHelper not run — this workspace has no persisted trust; accept the trust dialog here once interactively, or set projects["/Users/you/project"].hasTrustDialogAccepted in /Users/you/.claude.json.
```

Claude Code connected the server with its static `headers` alone and skipped its `headersHelper`. The helper is a shell command, and the folder has no saved trust. Saved trust comes from setting the folder's entry in `~/.claude.json` by hand or, outside the home directory, from accepting its trust dialog in an interactive session.

Claude Code writes this line only in non-interactive mode, once per server. An interactive session records the same refusal in the debug log instead.